**What happens in tres-tx-story if the hash I give isn't in TRES, or my login has gone stale?**

The tres-tx-story skill, which the TRES Finance plugin for Claude Code uses to analyze a blockchain transaction by its hash, has an instruction for each case. When the transaction isn't found, Claude is told to say that the hash wasn't found in TRES and to ask whether you want to check the hash or try a different one. When authentication fails, Claude is told to have you check the TRES connection and re-authenticate. The session check itself is the skill's first step, a call to `get_viewer` on the TRES Finance MCP server.